**Q: Estimating effort here. One service uses Bedrock's Messages endpoint, another uses Converse. Do both need their payloads rewritten for Claude Platform on AWS?**

Only the Converse one does. The service on Claude in Amazon Bedrock (`bedrock-mantle`) already sends Messages API request bodies, so its payloads stay. Its changes are:

1. The base URL, now `aws-external-anthropic.{region}.api.aws`.
2. The SigV4 service name, now `aws-external-anthropic`.
3. Model IDs, for example `anthropic.claude-haiku-4-5` becomes `claude-haiku-4-5`.
4. The added `anthropic-workspace-id` header, required on inference and resource requests.

Your Converse service runs on `bedrock-runtime`. It needs those same four kinds of change, plus a rewrite of its request and response shapes into the Messages API format. The same extra work applies to code that calls InvokeModel, so allow more time for either.